**Picking up yesterday's session and landing in an unexpected folder**

Priya, a mobile developer, keeps each Claude Code session in its own git worktree, a separate working directory with its own files and branch. One morning she resumes a session interactively and sees a warning she doesn't recognize.

Claude Code reports it whenever an interactive resume can't put a session back into its worktree. The opening words identify which of four cases occurred:

```text
Your worktree <path> no longer exists
Could not verify your worktree <path> this time
Did not re-enter your worktree <path>
Could not re-enter your worktree <path>
```

The first means the directory was removed. The second is a verification failure, usually transient. The third is a refusal on safety grounds. The fourth means Claude Code couldn't vouch for the worktree from the launch location. Priya matches the first few words to decide her next step. Non-interactive `-p` runs and the Agent SDK use differently worded messages.